Finding biomedical papers by a particular author, in a particular journal, or on a keyword is something Claude can do on request, and it also accepts advanced query syntax. After a paper turns up, follow-up questions like "Who were the authors for that study?" are answered from its metadata: abstract, author list, publication date, citations and a link to the complete article. Both abilities come from the PubMed connector, which gives Claude access to the PubMed database of biomedical literature.